Changing instructions partway through a conversation by rebuilding the history is a pattern to retire when Messages API code leaves Claude Opus 4.7 or any older Opus model for Claude Fable 5.2. Its replacement is the mid-conversation system message. The same code also drops any context-window beta header. Older models add more work on top: code on Claude Opus 4.1, for example, completes the 4.7, 4.6, 4.5, and 4.1 groups of steps.